Policy exceptions at a car-rental company go through a cloud governance board that meets once a month. A developer planning safeguards for an internal Claude fleet-pricing assistant had left that paperwork for the final week.

It should move to the top of the schedule. Enterprise Frontier Safeguards (EFS), in beta on Claude Platform, uses a customer-owned bucket, here on Amazon S3, that Anthropic reads and writes. The company's AWS organization blocks outside accounts with resource control policies (RCPs), and Anthropic's AWS account is an outside account. Any customer in that position should ask early for an exception for Anthropic's AWS account.

The developer files the request while choosing the bucket's cloud account and region, ahead of the day when the cloud admin runs the setup file from the Claude Console.